Choir directors use a rehearsal planner to ask about pieces in a songbook PDF. The developer's template opens with the director's question, appends the file last, and passes along whatever page number the director read from the printed corner of the paper copy.

Two prompt-writing practices for PDF support on the Claude API change that template. The PDF should come before the text in the request. Pages should be cited by their logical page numbers, meaning the numbers a PDF viewer shows.

In Python, the `content` list of the user message becomes:

```python
[
    {"type": "document", "source": {"type": "base64", "media_type": "application/pdf", "data": pdf_data}},
    {"type": "text", "text": "Which voice parts sing on page 47?"},
]
```

`pdf_data` is the base64-encoded songbook, and 47 is the number displayed in the viewer. The planner's form can ask directors for that number.